Simple Chat App, a demo in the GitHub repository anthropics/claude-agent-sdk-demos, has three architectural parts. The frontend is built with React, Vite and Tailwind CSS. The backend is built with Node.js, Express and WebSocket, using the `ws` library. The agent is the Claude Agent SDK, which is integrated directly on the server. For production, the app's README suggests moving the SDK into a separate container or service for better security isolation.